**Describing the wanted behavior**

"Be specific about the behavior you want" is a migration rule for prompts that move from an earlier Claude generation to a current model, a group that includes Claude 4.6 and later models and Claude Haiku 4.5. The rule asks the prompt's author to describe exactly what should appear in the output. A team porting a release-notes generator, for example, would state which sections it expects and what each one should contain, rather than carrying over a one-line request unchanged.